The Maven Bio connector, a life sciences data plugin in the Claude marketplace, lists 16 tools. In the order shown on its listing, they are `aggregate_records`, `fetch_related`, `get_artifact`, `get_deals`, `get_financials`, `get_financings`, `get_monitors`, `get_recent_events`, `list_artifacts`, `match_entity`, `read_document`, `research_bio_evidence`, `research_entity`, `research_landscape`, `search_documents` and `search_entities`. The listing presents the tool names alphabetically.